Joint work on security and privacy capabilities at the level of architecture, and not only policy, was what Salesforce's Meir Amiel singled out as encouraging about his company's collaboration with Anthropic. He was describing Salesforce's participation in a private beta, in an interview that appeared on December 18, 2026. The product in question was Claude's Enterprise Frontier Safeguards, which Anthropic's article noted was in public beta by that date.